The write access list for a visual-effects studio's Slack setup has 1,240 entries, all added by hand in claude.ai. A pipeline developer's tool reads it and removes retired repositories without trouble, but adding one new shader repository fails.

This is expected in the Claude Tag API (beta, for Claude Enterprise organizations). The list belongs to a Bundle, the set of instructions and access attached to Slack channels or workspaces. A list filled in claude.ai can be longer than 1,000 entries, and the API will return it, accept it back, and let you drop entries. An addition is different: Update Bundle Repositories accepts it only when that same request leaves the list at 1,000 entries. Otherwise it returns `400` with `repository_limit_exceeded`.

Here the developer must leave out at least 241 existing entries in the request that adds the shader repository.